To see a process laid out visually while chatting with Claude, send "Map this process on a whiteboard from start to finish." To compare choices, try "Put the options for this decision on a whiteboard, with the trade-offs of each." For launch planning, write "Start a whiteboard to plan our product launch." Requests like these work in any chat, and they start a shared board in Claude Whiteboards, which is in beta.